Ngozi's research assistant app fires off two lookups at once, then treats the next line it reads as the answer to the first. Sometimes that line turns out to be a progress update, or the answer to the other lookup.

Her app is a Model Context Protocol (MCP) client on the stdio transport (specification version 2026-07-28), where it runs the server as a subprocess. Every server message arrives on one shared `stdout` channel, one per line, and there are no per-request streams. Her reader has to sort three kinds of message:

1. Responses to client requests, matched by JSON-RPC `id`.
2. Notifications about an in-flight request, such as `notifications/progress` and `notifications/message`.
3. Notifications delivered for an active `subscriptions/listen` request.

A single read loop that inspects each line and matches responses by `id` removes the mix-up.